Claude Opus 5.6 and Claude Sonnet 5.6 differ in price but share several specifications. Opus 5.6 costs $4 input / $20 output per million tokens, and Sonnet 5.6 costs $2 / $10. Each has a 1M-token context window, 128K max output on the synchronous Messages API, always-on adaptive thinking, `medium` default effort on the Claude API, and an October 2026 reliable knowledge cutoff.